**Tracing background subagents in Claude Code telemetry**

Anyone reading OpenTelemetry (OTEL) traces from Claude Code will find a background subagent's spans nested beneath the dispatching Agent tool span. That nesting came from a trace parenting fix in version 2.1.145. To identify agents in the data, the same version gave each `claude_code.tool` span two new attributes, named `agent_id` and `parent_agent_id`.